A freelance translator keeps every client deadline and call in a calendar app on her Mac. She already uses Claude for drafting emails and wonders whether it could also look after her schedule, so that she stops switching between two windows all day.

Her calendar app is BusyCal, and the Claude marketplace lists a plugin for it under the same name. The BusyCal plugin's listing, at claude.com/marketplace/plugins/busycal, describes its purpose in one line: "Manage your calendars, events, tasks, and availability in BusyCal." Those four areas match what she juggles: separate calendars, scheduled calls, to-do items and open hours.

To get it, she opens that marketplace page and selects "Add to Claude", a link that opens in a new tab. The plugin works through BusyCal on her Mac.